**A hostname that changes after approval**

A penetration tester shows Ingrid a hole in her MCP server. The tester's callback hostname passed the address check at sign-up, and later webhooks reached a private machine. Her server checks each URL once and trusts it afterwards.

This is DNS rebinding: the attacker returns a public IP at subscribe time and a private IP at delivery time. The MCP Events extension (SEP-3415, 2026-10-05) therefore says that callback URL validation MUST be performed at delivery time, and not only when `events/subscribe` is called. To deliver, the server:

1. Resolves the hostname.
2. Checks the resolved IP against the blocklist of addresses that are not globally routable.
3. Connects directly to that validated IP, sending the original hostname in the `Host` header and TLS SNI.

Connecting to the checked IP stops the address from changing between the check and the connection.